Downloading a Zoom meeting transcript takes two steps in the partner-built Zoom plugin's example. First, keep the entries of `recording_files` whose `file_type` is `TRANSCRIPT`, `CC` or `SUMMARY`. Second, request each `download_url` with the bearer token:

```javascript
const transcriptResponse = await fetch(file.download_url, {
  headers: { 'Authorization': `Bearer ${accessToken}` }
});
```

A `file_extension` of `VTT` leads to `transcriptResponse.text()`, and `JSON` leads to `transcriptResponse.json()`. The file list itself comes from `GET /v2/meetings/{meetingId}/recordings`, part of Zoom's Cloud Recording API.